Before sending a new invoicing feature to legal, Sofia, a program manager, asks what she should gather. Some early decisions were argued out in ticket comments and never reached the requirements document.

The launch-review skill in the product-legal plugin of Anthropic's claude-for-legal repository lists five inputs. The first is the PRD (product requirements document), from a file, Drive or the launch tracker ticket. Next come the spec or design doc if it is separate, and the marketing plan if there is one. The launch date is used to calibrate urgency. The launch tracker ticket is pulled for context and comments if the tracker is connected.

Those old comments have a route in too. If a Jira or Linear MCP connection is set up, the skill tells Claude to pull the ticket history, because earlier comments often hold context that the PRD doesn't capture.